# Questions and answers about /termination-review

**Where does the skill come from?**
It belongs to employment-legal, the Employment Counsel plugin in Anthropic's GitHub repository anthropics/claude-for-legal.

**What does it cover, and what does a user give it?**
Its scope is high-risk flag detection, severance and release, and final pay timing by jurisdiction. The user either describes the termination or attaches documentation. Phrases such as "term review", "reviewing a termination" and "can we fire this person" are its intended cues, as is any description of a termination scenario.

**Which part of the workflow does the skill rank highest?**
Step 2, the high-risk flag scan. Claude is told to check every flag in the plugin's configuration. By default there are eight: recent complaint, protected leave, protected class plus timing, whistleblower, thin documentation, comparator problem, contract/handbook promise, and exempt misclassification.

**Does an in-house lawyer have to pick a matter first?**
Not by default. Matter workspaces, which give each matter its own context and output folder, are disabled by default for in-house users (`Enabled` is `✗` under `## Matter workspaces`). The skill then uses practice-level context and the matter machinery stays invisible.

**What changes when matter workspaces are enabled?**
With no active matter, the skill has Claude ask which one applies. The user answers `practice-level` or runs `/employment-legal:matter-workspace switch <slug>`. Claude is told to load the active matter's `matter.md` for matter-specific context and overrides and to write outputs here:

```
~/.claude/plugins/config/claude-for-legal/employment-legal/matters/<matter-slug>/
```

**Can a review draw on a different matter's files?**
Only when `Cross-matter context` is `on`. Otherwise the skill says never to read them.